A data protection counsel spends her week on four recurring jobs: checking vendors' data terms, sorting assessment requests from project teams, answering people who ask about their personal data, and wondering whether the published policy still matches what the company does.

Each of those jobs maps to a function of the Privacy Legal plugin for Claude, as Anthropic describes it. The plugin reviews DPAs (data processing agreements) against the user's playbook. It triages PIAs and DPIAs (privacy impact assessments and data protection impact assessments). It drafts responses to DSARs (data subject access requests) with the right statutory timeline. It also watches for drift between what an organization's policy promises and what its practice does. She can run it in Claude Cowork or the Microsoft 365 add-ins, with a human in the loop: she reviews and approves the drafts before they go further.